To retrieve or change account and vacation settings in a Mac email client from Claude, a user can turn to a plugin with dedicated tools for the job. Account settings are read with get_account_settings and changed with update_account_settings, and vacation settings use get_vacation_settings and set_vacation_settings. A further tool, enable_disable_account, is also in the set. The plugin that supplies them is Airmail, through the Airmail MCP server listed in the Claude marketplace.